# Exercise: find the flaw in each cloud configuration

Each setup below uses the Anthropic Terraform provider and has one problem.

**A. Claude Platform on AWS**

```hcl
provider "anthropic" {
  platform       = "aws"
  aws_region     = "us-west-2"
  aws_account_id = "123456789012"
}
```

**B. Claude Models on Google Cloud (Anthropic managed)**

```hcl
provider "anthropic" {
  platform     = "google_cloud"
  workspace_id = "wrkspc_01AbCdEf23GhIj"
}
```

**C. Claude Managed Agents on Amazon Bedrock**

```hcl
provider "anthropic" {
  platform   = "bedrock"
  aws_region = "us-east-1"
}
```

**D.** Setup C is repaired, but the job that runs it exports `AWS_BEARER_TOKEN_BEDROCK`.

## Solutions

**A** lacks `workspace_id`, the fourth required argument. Create the first workspace in the AWS Console, add an ID such as `"wrkspc_01AbCdEf23GhIj"`, and make sure `aws_region` is that workspace's region.

**B** lacks `google_cloud_project`, which is required alongside `platform` and `workspace_id`. The workspace itself may be the Default Workspace, one made in the Claude Console, or one made by `anthropic_workspace` in a separate configuration.

**C** lacks `aws_account_id`, such as `"123456789012"`. The absent `workspace_id` is fine, because Bedrock requires only `platform`, `aws_region` and `aws_account_id`. Confirm also that the region is among those where Claude Managed Agents is available.

**D** stops because the variable holds an Amazon Bedrock API key, which Claude Managed Agents doesn't accept. Unset it, and supply AWS credentials through the default AWS credential provider chain or through a profile named in `aws_profile`; the provider signs requests with those.